A business school student preparing a talk on sales operations wanted a first-person account from someone who manages thousands of customer accounts with an AI tool. One such account is the claude.com article "How an Anthropic sales leader uses Claude Cowork to run a 4,000-account book", written by Travis Bryant, Head of US Mid-Market GTM (go-to-market) at Anthropic. To introduce him accurately, the student needed the scope of his job. Bryant is responsible for 4,000 accounts split between two groups, mid-market tech and industries. He defines mid-market tech as companies that aren't startups anymore but aren't large enterprises yet either. Industries cover everything else, from financial services and healthcare to retail and manufacturing.